**Q: Where do the SDK key and secret for Zoom's iOS Meeting SDK come from? Same place for both, right?**

Yes, both come from one place. According to the iOS Meeting SDK reference in the partner-built Zoom plugin (in Anthropic's anthropics/knowledge-work-plugins repository), the path is Zoom Marketplace -> Meeting SDK app -> App Credentials. `ZOOM_SDK_KEY` is the SDK signing identity, and `ZOOM_SDK_SECRET` is the server-side signing secret. The reference marks each of them as required.

One warning comes with them: the reference says to "Keep secrets server-side only." After copying `ZOOM_SDK_SECRET` from App Credentials, store it on your server and leave it out of the iOS app.